Halfway through a long session with Claude Fable 5.2, an application may need the model to follow a different rule, such as writing shorter status notes. Rewriting the original system prompt or an old message can make the resumed request fail the prefix check and end in a 400 error. The safe place for the rule is the most recent turn of the conversation. If the platform offers mid-conversation system messages, the application can instead add the rule as a system message appended to the conversation.